Per-team cost rows in the Claude API's beta cost report can add up to more than the organization spent. The cause is any-membership counting under `group_by[]=rbac_group_id`: someone in multiple RBAC groups (teams) is counted in full in every one. For the real total, repeat the query with no `group_by[]`. Teams appear as `rbac_group_...` IDs, consistent with the activity resources and accepted by `rbac_group_ids[]`. Users belonging to no group on a given UTC day share one row with a null ID.

```bash
curl -G https://api.anthropic.com/v1/organizations/analytics/cost \
    -H 'anthropic-version: 2026-10-21' \
    -H 'anthropic-beta: analytics-usage-cost-2026-08-24' \
    -H "Authorization: Bearer $ANTHROPIC_API_KEY" \
    -d 'starting_at=2026-09-01T00:00:00Z' \
    -d 'group_by[]=rbac_group_id'
```